**Q: Org owner in Claude here. How do I add Blackbaud for my team?**

As an organization owner, you add the Blackbaud connector from Claude's connectors directory:

1. Open the connectors directory.
2. Search for Blackbaud and open its page.
3. Select **Connect for your team** or **Add for your team**.
4. Follow any prompts that appear to finish.

The Blackbaud connector is what links Claude to Raiser's Edge NXT fundraising data. These steps are the owner's share of the setup. Blackbaud marketplace admins have their own steps in the Blackbaud Marketplace, and individual users have steps of their own, which include signing in with a Blackbaud ID.